The portfolio-rebalance-review skill in Anthropic's Claude for Financial Advisors plugin regards a client risk tolerance captured in meeting notes as weaker than a policy document, so Claude is told to quote it as stated, with its date. Its form decides its use. A tolerance carrying numbers, such as "no more than a 15% drawdown" or "keep equity under 70%", is a usable reference, and a figure can be framed within or outside it. A single word such as "moderate" or "conservative" is quoted beside the figure as context only, with no verdict computed, and the advisor makes the call.